**Q: We configure Claude Desktop on 3P by scripting a copy of the local configuration file onto each device, and never set egress hosts. Can users add outside marketplaces?**

Yes, in Claude Desktop on third-party (3P) 20.24353.0 or later. On a device whose only configuration is that file, script-copied or not, users can add a plugin marketplace from any public HTTPS address while `allowedEgressHosts` is unset or holds only entries for Web Fetch alone or Code sessions alone. The app then allows the marketplace's host, the public hosts it names for its plugins, and `registry.npmjs.org`, only for the commands that fetch the marketplace and its plugins.

To keep those hosts closed, set `allowedEgressHosts` to `[]`, which also limits Code sessions. To stop users from adding marketplaces, set `userPluginMarketplacesEnabled` to `false`.